The Analytics APIs are where a Claude Enterprise organization finds plugin usage reporting: which plugins and skills its members use, and how often. The Plugins API handles inventory and management instead of usage figures. The split matters for plugins that Anthropic publishes. Those are left out of the Plugins API inventory, yet the Analytics APIs still report how they are used.